**Undefined type errors when compiling a Zoom Linux app**

Undefined type errors in a project built on the Zoom Meeting SDK can come from the SDK's headers, some of which omit the includes they depend on. Placing `<ctime>` and `<cstdint>` ahead of the SDK headers addresses missing standard types. Related SDK headers also need arranging by dependency: `meeting_audio_interface.h` comes earlier than `meeting_participants_ctrl_interface.h`. The Zoom plugin's Meeting SDK Linux reference files this advice under include order issues.

```cpp
#include <ctime>
#include <cstdint>
#include "auth_service_interface.h"
```